**Every request fails against a laptop login service**

Sofia is learning to secure a C# tool server. She runs a test authorization server, the service that issues access tokens, on her laptop at an `http://` address. As soon as she points her server at it, calls come back as `500`, and she starts hunting for a typo in her token settings.

The cause is the URL scheme. ASP.NET Core's JWT bearer authentication, which a Model Context Protocol (MCP) server built with the C# SDK uses to validate tokens, fetches authorization server metadata over HTTPS only. Any other URL makes requests fail with a `500`.

For a local authorization server on plain HTTP, one option in `AddJwtBearer` lifts the restriction:

```csharp
.AddJwtBearer(options =>
{
    options.MetadataAddress = metadataUrl;
    options.RequireHttpsMetadata = false;
})
```

`metadataUrl` is her local server's metadata address. This setting is for development only, so Sofia removes it before deploying.